Acceptance of `block_binding` on the Claude Messages API follows the request's `thinking` type. With the `thinking-binding-controls-2026-08-01` beta header, the object is taken wherever that type allows it. A conversation that switches models can therefore keep `block_binding` in its requests, on the condition that every model in the route accepts it with the type being sent. For a model that lacks preserved thinking (the check of replayed reasoning against its conversation), the object is a no-op, although model-check drops, where the model cannot read a block, are still reported.